**How to look up and request Anthropic's compliance documentation**

These steps are for someone who uses, or is evaluating, an Anthropic product and wants to know which credentials Anthropic holds and how to get the documents.

1. Identify the kind of product. The Anthropic Privacy Center lists compliance credentials for commercial products such as Claude for Work and the Anthropic API. Claude Free, Pro and Max are consumer products and are covered separately. That separate coverage also applies when an account on one of those consumer plans uses Claude Code.

2. Note the exact name of the credential you are asking about. For SOC 2, Anthropic maintains both Type I and Type II for its commercial products, so say which type you mean, or ask about both. For HIPAA, the item is a HIPAA-ready configuration, and a BAA is available.

3. Go to Anthropic's Trust Portal. It holds more information about the credentials than the short list of names does.

4. Request copies of the compliance documentation through the Trust Portal, which is the place Anthropic designates for such requests.

Step 1 comes first because it decides whether the commercial list is the right reference at all. A person running Claude Code from a Max account should consult Anthropic's consumer product information, whereas a team building on the Anthropic API can use the commercial list directly.